A data engineer at an events company is archiving webinars and wants sound, camera footage, shared slides, spoken text and typed messages sent to five separate stores. Everything reaches her server over one connection, so she needs a way to sort it.

The Zoom plugin's RTMS lifecycle guide, found in the anthropics/knowledge-work-plugins repository, labels each kind of data with a number. RTMS streams media from Zoom meetings, webinars and Video SDK sessions, and media data arrives on the media WebSocket as JSON messages with a `msg_type` field. Type 14 is audio, 15 is video, 16 is screen share, 17 is transcript and 18 is chat. The guide parses each message with `JSON.parse(data)` and branches with `switch (msg.msg_type)`, one `case` per type. Her handler also needs a case for 12, the keep-alive request, which shares the same socket and is answered with type 13.